**ZDR and Claude Managed Agents: a flat no, or is there a carve-out?**

There is exactly one carve-out. Claude Managed Agents, which is in beta, is not eligible for zero data retention (ZDR), except for self-hosted Managed Agents under Legacy ZDR. Both parts of that exception matter: the deployment is self-hosted, and it is under Legacy ZDR.

Keep in mind how sessions work. A Managed Agents session is a stateful resource, and its transcript persists until you delete it, so removal is an action you take. This data handling status applies to the `/v1/agents`, `/v1/sessions` and `/v1/environments` endpoints.